Diego does support for a real estate firm's Windows video-tour app. Log files from agents contain lines such as "reason: 4" whenever a picture fails to load, and he has no idea what the numbers stand for.

The Zoom plugin for Claude, found in `anthropics/knowledge-work-plugins`, lists these values in its Windows Video SDK rendering example. They are canvas subscribe fail reasons, delivered to the `onVideoCanvasSubscribeFail` callback when a request to render a user's video in a window fails.

| Code | Reason |
|---|---|
| 0 | None |
| 1 | HasSubscribe1080POr720P |
| 2 | HasSubscribeTwo720P |
| 3 | HasSubscribeExceededLimit |
| 4 | HasSubscribeTwoShare |
| 5 | HasSubscribeVideo1080POr720PAndOneShare |
| 6 | TooFrequentCall |

The example's callback prints the reason value after the user's name. Diego's "4" corresponds to HasSubscribeTwoShare, which the example explains as a maximum of two share subscriptions.